Noor, a product manager, wants her deputy to read the weekly recap that Claude drafts for her. She hesitates because the recap draws on her inbox, where half-formed ideas sit next to final decisions, and she wants to see the text before her deputy does.

Claude Tag handles this when the recap routine runs in a channel of her own, one that holds only Noor and Claude plus anyone she invites. To use her own calendar, email or documents in that channel, Claude does three things. It asks Noor's permission. It accesses those materials as her. It lets her preview what it will post before the post appears in the channel.

Noor can therefore invite her deputy and still read each post first. If nobody else needs the recap, a direct message with Claude, which only she can read, remains the other option.